# Coordinates Versus References in the Claude Browser Toolset

Browser actions in the Claude Messages API need a way to say where on the page to act. The type `BrowserClickTarget` answers that question in one of two forms: a `BrowserCoordinateTarget`, which is a point in the viewport, or a `BrowserRefTarget`, which is a reference to an element.

| | `BrowserCoordinateTarget` | `BrowserRefTarget` |
|---|---|---|
| `type` value | `"coordinate"` | `"ref"` |
| Identifies | A point in the browser viewport | An element on the page |
| Fields | `x` and `y` (numbers) | `ref` (string) |
| Value comes from | Viewport pixels, the same frame as a full-viewport screenshot | A prior `read_page` or `find` result |
| Limits | Both numbers have a minimum of 0 | Scoped to the tab that produced it |

A coordinate is measured from the viewport's top-left corner: `x` counts pixels from the left edge and `y` counts pixels from the top edge.

```json
{ "type": "coordinate", "x": 200, "y": 90 }
```

A reference is a string such as "ref_7" that an earlier `read_page` or `find` call returned.

```json
{ "type": "ref", "ref": "ref_7" }
```

References come with a warning. Besides belonging to a single tab, they go stale after navigation or after a major re-render of the page.

The two forms are not interchangeable for every tool. The `file_upload` tool, which sets a file-input element's value to one or more files, accepts only an element reference: the `target` of `BrowserFileUploadInput` is typed as `BrowserRefTarget`. That input also needs at least one of `paths` or `document_ids`, and its optional `tab_id` falls back to the active tab.